**My code reads the first content block as Claude's answer. That broke after I enabled code execution. Why?**

When code runs, the answer comes after the record of that work. In a Claude API response using the code execution tool, each command the model ran is a `server_tool_use` block, and these alternate with their tool result blocks. The model's text follows them. Iterate over the content and branch on each block's `type` instead of relying on position. With the Python SDK:

```python
import anthropic

client = anthropic.Anthropic()

response = client.messages.create(
    model="claude-opus-5-6",
    max_tokens=4096,
    messages=[{"role": "user", "content": "Run code to compute 2 to the power of 200"}],
    tools=[{"type": "code_execution_20250825", "name": "code_execution"}],
)

for item in response.content:
    print(item.type)
```

If a client tool was called alongside code execution, the code execution result is absent and arrives in a later response, after you return the client tools' `tool_result` blocks.